A freight-quoting assistant on Claude Mythos 5.1 works harder on multi-leg shipments than on simple ones, within a single chat. The vendor is now asked to run it on several clouds and wonders whether special access is needed and whether the model can come along.

The assistant uses per-message `effort`, a beta set in a system message's `output_config`. On the Claude API and Google Cloud Vertex AI, it is open to any organization that sends the `mid-conversation-output-config-2026-07-01` header.

Two other platforms add limits. Claude Platform on AWS excludes the Mythos models from per-message `effort`, so the assistant would need another supported model there, such as Claude Opus 5.5. Microsoft Foundry supports it, but Claude Opus 5.6 and the Fable and Mythos models get it on Hosted on Anthropic deployments only, and that condition covers Claude Mythos 5.1.